**The "Update organization email domains" modal: adding a domain**

"Update organization email domains" is the modal in which Owners of a Claude Team or Enterprise organization add allowed email domains for members, provided the organization is not using domain capture. It appears after clicking "Add or edit domains" under Domains. The Owner enters the new domain, clicks the "+" button to add it, and then clicks the "Save" button.